**Decision guide: is a team ready for a 3-day close?**

The close-management skill in the finance plugin of Anthropic's knowledge-work-plugins repository describes an accelerated month-end close that finishes in three days. It offers workflow help, not financial advice, and its close activities should be reviewed by qualified financial professionals.

**What the schedule demands.** On T+1, the first business day after month-end, every journal entry is posted, whether automated or manual. All subledger reconciliations, the bank reconciliation, the intercompany reconciliation and the preliminary trial balance are due that same day. T+2 holds all balance sheet reconciliations, the tax provision, consolidation, draft financial statements, flux (variance) analysis and management review. T+3 is left for final adjustments, hard close (finalizing the statements), the reporting package and the forecast update.

**What to check first.** The skill lists six prerequisites, which can be put as questions:

1. Are recurring journal entries for depreciation, amortization and standard accruals automated?
2. Does reconciliation run continuously during the month instead of all at month-end?
3. Is intercompany elimination automated?
4. Are pre-close activities such as cut-off and accrual estimates finished before month-end?
5. Is the team empowered, with clear ownership and minimal handoffs?
6. Are sub-systems integrated in real time or near real time?

**If the first answer is no,** the team has what the skill calls the manual journal entries bottleneck, in which recurring entries are prepared manually each month. The solution is to automate standard recurring entries in the ERP (enterprise resource planning) system.

**If the second answer is no,** the related bottleneck is slow reconciliations, whose root cause is starting from scratch every month. The skill's remedy is continuous or rolling reconciliation.